**Q: When an `always_ask` custom tool hits my `canUseTool` callback, what name do I receive, and what do I return to approve it?**

In the TypeScript Claude Agent SDK (v0.3.301 or later, which `permission_policy` requires), the callback receives the fully qualified name, in the form `mcp__{server_name}__{tool_name}`. Return `behavior: "allow"` with the input to approve the call. Below, `weatherServer` is the config object returned by `createSdkMcpServer()`:

```typescript
options: {
  mcpServers: {
    weather: {
      ...weatherServer,
      tools: [{ name: "get_temperature", permission_policy: "always_ask" as const }]
    }
  },
  allowedTools: ["mcp__weather__get_temperature"],
  permissionMode: "default",
  canUseTool: async (toolName, input) => {
    console.log(`Approval requested for ${toolName}`);
    return { behavior: "allow", updatedInput: input };
  }
}
```

Although the tool is in `allowedTools`, the policy sends the call to the callback. A `query()` script that asks about the temperature and logs the result prints `Approval requested for mcp__weather__get_temperature`, followed by Claude's answer.